Every list of suggested post topics that Ramón finds online reads as though it could apply to any personal trainer anywhere. He wants suggestions that reflect what his own followers responded to. The Antwork plugin in the Claude marketplace includes `antwork-ideas`, a skill for users who want content ideas, hooks or angles for their social posts. What sets it apart, according to the listing, is the basis for those ideas: they are grounded in what has actually worked for the user's account, "not generic brainstorming." A hook is the opening that makes someone stop and read, and an angle is the way a topic is approached. Ramón can ask in chat for ideas, hooks or angles.